**Hook `matcher` fields**

The `matcher` field of a Claude Code hook refers to tools by bare name. It does not use the parenthesized `ToolName(specifier)` format found in permission rules. The two look different even when they concern the same tool:

```
Bash               (hook matcher)
Bash(npm run *)    (permission rule)
```

A rule copied from `permissions.allow` or `permissions.deny` with its specifier attached is therefore the wrong shape for a `matcher`.